**Fields of the approve/reject event in Claude Managed Agents? Need the exact shape.**

The event is `user.tool_confirmation`, and it takes these fields:

- `tool_use_id`: the event ID of the paused call, which starts with `sevt_` (not a `toolu_` ID).
- `result`: `"allow"` or `"deny"`.
- `deny_message`: optional on a deny, and delivered to the agent as the rejected tool result.

```json
{ "type": "user.tool_confirmation", "tool_use_id": "sevt_abc123", "result": "allow" }
{ "type": "user.tool_confirmation", "tool_use_id": "sevt_def456", "result": "deny", "deny_message": "Read .env.example instead" }
```

Check the triggering event before you reply. Its `evaluated_permission` field holds the outcome of the permission check, and a confirmation is valid only when that value is `"ask"`. For any other event, including a call that the server denied under the `auto` policy, the API returns a 400.